Claude Cowork is described in Anthropic's Claude Cowork product guide as "the place where work gets done." The guide says that Cowork meets work where it already lives, and it names three such places. The first is the user's local files and folders. The second is connected cloud apps, with Slack and Google Drive given as examples. The third is the browser, which Cowork reaches through Claude in Chrome.